Most days, Hana's spreadsheet-analysis service prints what Claude's Python code produced. Now and then it crashes with a missing-key error, because she wrote it expecting a single kind of outcome.

When Claude uses the code execution tool, the Claude Messages API response contains a `code_execution_tool_result` content block. That block has a `tool_use_id` and a `content` that takes one of three shapes, told apart by `type`: `code_execution_tool_result_error`, `code_execution_result`, or `encrypted_code_execution_result`. The encrypted shape replaces the ordinary result when the code called the web search tool, and it has no `stdout` field. Hana's handler needs a branch for each shape. Here it is in Python, where `block` is the parsed content block:

```python
content = block["content"]
if content["type"] == "code_execution_tool_result_error":
    print("error:", content["error_code"])
elif content["type"] == "code_execution_result":
    print(content["stdout"])
elif content["type"] == "encrypted_code_execution_result":
    print("stdout encrypted, exit", content["return_code"])
```